`lsof -ti:3000 -sTCP:LISTEN` is the check the assistant-ui × Claude Managed Agents quickstart's setup guide recommends for duplicate dev servers, and it should print exactly one PID. The guide warns that `next dev` will start beside a leftover server on port 3000, and the two then split traffic silently. Symptoms are clicks that seem to do nothing or an SSE tail (the live event stream) that never connects. Stray servers are killed with:

```bash
lsof -ti:3000 -sTCP:LISTEN | xargs kill
```

The `-sTCP:LISTEN` flag matters, because without it lsof also matches unrelated processes.